**Which connector handles OneNote and SharePoint lists?**

A team on Claude Desktop with third-party inference that wants Claude to work with OneNote, a SharePoint list, a sharing link, or an HTML page on a SharePoint site has only one choice among the two Microsoft 365 connectors. The remote connector, hosted by Anthropic, doesn't work with any of these. The team needs the local Microsoft 365 connector, the one included in the desktop app.